**My `description` is already very detailed. Can I drop the grading criteria when seeding a Claude Managed Agents session with an outcome?**

No. However thorough the `description`, every `user.define_outcome` event needs a `rubric`. The two do different jobs in the Managed Agents beta: `description` is the task, while the rubric is what a separate grader scores each iteration against. Write it in Markdown as explicit criteria that can each be graded on their own, such as "CSV has a numeric `price` column".

Leaving it out is costly when you seed the session through `initial_events`, the array of events passed at creation. A `user.define_outcome` with no `rubric` in that array doesn't merely get skipped. The whole session create is rejected with a 400.